Mei audits a fleet where all of Claude Code's lock-down switches live in a settings file, while a higher-priority policy that someone added later contains none of them. She needs to know which protections still work.

The `allowManaged*Only` locks behave differently when they sit in an admin source below the winning managed source, the one Claude Code selects. From a lower source, the two sandbox locks, `allowManagedDomainsOnly` and `allowManagedReadPathsOnly`, still apply. `allowManagedPermissionRulesOnly` still blocks allow rules and `additionalDirectories` from parent settings, which are settings a host app passes when it starts Claude Code.

Two effects need the winning source by default: the hooks lock `allowManagedHooksOnly`, and the effect of `allowManagedPermissionRulesOnly` on the developer's own rules. Mei copies the locks into the winning source to get those. Under the `managedSourcesBehavior` merge opt-in, Claude Code instead applies the strictest value any source sets for every lock.